A clinical pharmacologist is designing a trial with timed blood samples after dosing and a check-in half a year later. She wants to know how early or late each appointment may fall, and whether one rule can cover both.

The NIH/FDA clinical trial protocol template, shipped with the clinical-trial-protocol skill in Anthropic's `anthropics/healthcare` repository, says allowable windows should be stated for all visits in the Schedule of Activities (Section 1.3). Each window depends on feasibility and on the relevance of that time point to the study endpoints, so windows can differ widely. Pharmacokinetic (PK) studies may allow little or no variation, with required time points measured in minutes or hours. A 6-month follow-up visit might have a window of several weeks.

The window is written beside the visit day, as in the template's example column heading "Visit 2 Day 7 ±1". She sets tight limits for sampling and a looser one for follow-up.